**Q: I work in marketing and thought Claude Code was only for source code. Can it do anything with my CSV files?**

It can work with data files too. Drag the file into the Claude Code prompt, or @-mention it by typing `@` and the path. To summarize patterns as an HTML page with charts:

```text
read @reports/q1-signups.csv, summarize the key patterns, and write the results to an HTML page with charts, then open it in my browser
```

To find weak headlines and get new variations under a character limit:

```text
read @ads-performance.csv, find the underperforming headlines, and generate 20 new variations that stay under 90 characters
```

Replace the file paths, the number of variations, and the character limit with your own.